Nearly 90% of the Fortune 500 and more than 8,500 U.S.-based private companies are counted as clients in one listing on the Service partners page of the Claude marketplace. The services that the firm says it provides to them are audit, consulting, tax and advisory. These figures are the claim of Deloitte, which holds the Global Premier tier.